**Most of my work in Superhuman Docs is tables. How fine-grained is the Claude plugin's table support?**

Tables get ten tools in the Superhuman Docs plugin, the largest group among the 24 on its Claude marketplace listing. They split into four levels:

- Whole tables: `table_create` and `table_delete`
- Columns: `table_columns_read`, `table_columns_manage` and `table_columns_delete`
- Rows: `table_rows_read`, `table_rows_manage` and `table_rows_delete`
- Views: `table_view_manage` and `table_view_delete`

Columns and rows follow the same three-part pattern of read, manage and delete. Views have only manage and delete tools, with no read tool listed for them. Every one of the four levels includes a delete tool.